**Making sure the cluster pulls the same images every time**

Once, a tag that Kofi depended on was moved to a different build and his nodes quietly diverged. Now that he is installing self-hosted sandboxes for Claude Managed Agents, he wants every pull to return what the release named.

A registry tag can be moved, and a digest cannot, so the Helm chart accepts digests for the `cma-dispatcher` and `cma-sandbox` images. Kofi copies them from the release notes or from the release's `sandboxes_X.Y.Z_checksums.txt`, and puts them in `image.dispatcherDigest` and `image.sandboxDigest`:

```yaml
image:
  dispatcherDigest: <cma-dispatcher digest>
  sandboxDigest: <cma-sandbox digest>
```

The cluster then pulls exactly the images that the release names. If his cluster admits images by policy, he can write that policy to allow exactly those two digests.